Reviewers of campaign drafts should be able to spend their time on whether a piece fits, without having to redo its tone. For drafts produced in Claude Cowork, that depends on Claude treating the brand guide as a firm constraint instead of loose inspiration. The prompt wording that sets this up is "Hold our voice and the approved messaging exactly."